Three applications at a car dealership group need the same approved trade-in appraisal instructions for Claude. Each team keeps a private copy, and nobody can say which copy is current or who maintains it.

The instructions form an Agent Skill, a directory with `SKILL.md` and bundled files. Deployment has two parts. Upload the Skill through the Skills API (`/v1/skills`), which makes it available to all members of the workspace. Then document it in an internal registry that the organization maintains, recording purpose, owner and version:

- Purpose: trade-in appraisal summaries
- Owner: used-vehicle systems team
- Version: the currently deployed version

Two cautions apply. Sharing works differently on Claude Models on Google Cloud (Anthropic managed). Also, Skills uploaded through the Skills API are not covered by automated content scanning, so API deployments rely on the review checklist and version pinning.